A freelance editor recently became a member of the Model Context Protocol (MCP) Governance Working Group. She has improved a governance page, but she finds that she cannot open a pull request against the MCP specification repository.

The restriction is intended. Pull request creation on that repository is limited to members of the `modelcontextprotocol` GitHub organization, and a WG Member is not necessarily an organization member.

The group's charter gives people in her position a route with two parts. She drafts the governance doc change from a fork or from a repository owned by the working group. Then someone in the group who belongs to the `modelcontextprotocol` organization opens the pull request and names her as the author, so the work is credited to her even though another person submits it.